# Access Transparency on Claude Platform

Access Transparency is the feature that gives an organization a record whenever someone at Anthropic views its data. Each record is an event of type `anthropic_access`, delivered in the organization's Compliance API Activity Feed.

Organizations using Enterprise Frontier Safeguards (EFS) or Enterprise Data Controls, which is in beta on Claude Platform, don't enable the feature by hand. It switches on automatically on Claude Platform, on Claude Models on Google Cloud (Anthropic managed), and on Claude Platform on AWS, and it can't be turned off. Recording begins within 2 hours after it comes on.

Activation happens one workspace at a time, and the triggers depend on the platform. On Claude Platform and on Claude Models on Google Cloud (Anthropic managed), any of three actions activates it for a workspace: turning on EFS, attaching a customer-managed key, or turning off Anthropic Human Review. Human Review is the process in which a small, specialized Anthropic team can look at what automated safety monitoring finds. Claude Platform on AWS has two triggers: turning on EFS for the workspace, or attaching a customer-managed key to it.

The organization's remaining workspaces produce no records unless Access Transparency is on for the entire organization. A company that offers EFS to its own customers is subject to different Access Transparency rules, but those rules apply only in the organization that carries the customers' traffic.